Gustavo runs an online bicycle-parts shop and wrote a Model Context Protocol (MCP) server for it. His `add_item` tool quietly assumes that there is a current cart in memory for whoever is connected. With some clients, the cart vanishes between one call and the next.

SEP-2567 (Final, created 2026-03-11) removes protocol sessions and describes what stateful servers do instead: use an explicit state handle. This is an identifier that a creation tool returns and that subsequent tools accept as a parameter, replacing implicit session-scoped state.

For Gustavo, that means adding a creation tool, `create_basket`, which returns a `basket_id`, and making his other tools take that value:

```jsonc
{ "name": "add_item",
  "arguments": { "basket_id": "bsk_a1b2c3", "sku": "shoes" } }
```

The model carries the ID from call to call, and the server uses it to find the right cart. Handles are a recommended tool-design pattern, not a new protocol construct.